Beta headers give developers access to experimental features and new model capabilities ahead of their arrival in the standard Claude API. One example is `compact-2026-09-04`, which is required for compaction with preserved thinking, a beta on select Claude models that lets thinking blocks stay valid in turns kept after an API-written summary of older messages.